Requests that use on-demand compaction must carry the beta header `compact-2026-09-04`. On-demand compaction is a beta feature of Claude's Messages API: the application sends the conversation with the parameter below, and the response holds a single signed `compaction` block containing the summary.

```json
"compaction": {"type": "summarize"}
```

The header is needed on that summarization request and again on every later request that includes the signed block.